**`read_console`**

`read_console` is an action in the browser toolset of the Claude platform's beta Messages API. It returns console output, meaning log entries, errors and warnings, one line per entry. The output covers what accumulated since the driver attached to the tab and since the last read. For a tab that predates attach, an empty result does not mean no traffic.